**C# SDK v13: is every `Type` property an enum now?**

*I'm about to search and replace across our Claude integration and want to know the scope.*

No, and searching only for `Type` would also miss some cases. In version 13 of Anthropic's C# SDK, the change from `JsonElement` to `ApiEnum<string, T>` applies to the property that identifies which variant a union class holds. Usually that is `Type`, as in `ContentBlock.Type`. A few unions use `Name` or `Command` for this, and those properties switch as well; `BetaMemoryTool20250818Command.Command` is one example.

Variant classes keep the old shape. `TextBlock.Type`, for instance, remains a `JsonElement`, so leave code that reads the `Type` of a variant class as it is.